**Migrating from Opus 4.7 to Opus 5: what changes for thinking?**

*Our Ruby requests carry no `thinking:` argument at all. Anything to watch for?*

Yes, the meaning of that omission flips. On Opus 4.7 and Opus 4.8, leaving `thinking:` out meant no thinking. On Claude Opus 5, thinking is on by default, so the same request runs adaptive thinking, exactly as if you had sent `{ type: "adaptive" }`.

To keep thinking off on Claude Opus 5, say so in the `client.messages.create` call:

```ruby
thinking: { type: "disabled" }
```

That value is accepted only when effort (`output_config.effort`) is `high` or lower. Combining it with `xhigh` or `max` makes the Claude API return a 400.